Sketching the "connect your account" button for a podcast show-notes generator, a developer knows the studio's browser must go to a page where it approves paying for its own Claude usage. He can't see how that page will know which product sent the visitor.

The answer is the client ID. With Linked billing (beta, Claude API), customers pay through their own Claude organization, and the product is registered as a Claude Platform OAuth app. Anthropic's authorization server for such apps is `auth.claude.com`. Every request to that server carries the app's client ID, and this includes the redirect that takes a customer to the approval page.

He finds the value labeled **Client ID** at the top of the app's page in the Claude Console, where it begins with `clid_`. The client ID is public, so its appearance in the redirect is expected.